**Procurement asks who runs the service, how requests are authenticated and where the bill comes from if we adopt Claude Platform on AWS. What do I tell them?**

Anthropic runs it. Claude Platform on AWS is Anthropic-operated access to the Claude Developer Platform, reached through AWS infrastructure. AWS supplies three pieces. Requests are authenticated with SigV4, the AWS request-signing scheme. Access is controlled through AWS IAM, the AWS identity and permissions system. Billing goes through AWS Marketplace.

The short version for your form is this: the operator is Anthropic, authentication is SigV4, access control is AWS IAM, and billing is AWS Marketplace. Take care that nobody files it under Amazon Bedrock, which is a separate offering where AWS itself runs the service.